**We pulled a tool for safety reasons. If live conversations are pinned to their old `tools`, do they just keep it?**

No, apply a safety change to running conversations as well. On Claude models with preserved thinking, such as Claude Sonnet 5.5, editing `tools` or the top-level `system` can invalidate existing thinking, so append the change instead.

To remove a tool, append a system message with a `tool_removal` block, and send the beta header that applies to your case. To change an instruction, append a system message after the newest user message, on a model that accepts system messages:

```json
{
  "role": "system",
  "content": "Read-only mode is on. Do not edit files."
}
```

A system message doesn't guarantee that the instruction is followed, so also enforce limits like read-only mode in the code that runs your tools.